**Q: We use Gerrit. Does Claude Code query our review server, and does it send credentials when it does?**

It makes one narrow lookup, and it is anonymous. When a Claude Desktop Code tab session starts or resumes on a trusted checkout whose `origin` is a `googlesource.com` host, Claude Code asks that host's `-review` server (`*-review.googlesource.com`) for the open change matching HEAD's `Change-Id`. This happens once per start or resume.

Other session types skip the lookup, and no other Gerrit host is contacted, so a Gerrit server outside `googlesource.com` doesn't receive it. The lookup is optional, and `CLAUDE_CODE_DISABLE_NONESSENTIAL_TRAFFIC` disables it.